A crossword hint service has been pinned to `claude-sonnet-4-6` since launch. Solvers now want to see how Claude cracked a cryptic clue, and the developer wonders whether that requires a model upgrade first.

It doesn't. Streaming thinking summaries, a stable Claude API feature enabled by setting `display` to `"summarized"` in `thinking`, supports `claude-sonnet-4-6`. The Sonnet models on the supported list are `claude-sonnet-5-6`, `claude-sonnet-5-5`, `claude-sonnet-5` and `claude-sonnet-4-6`. The Opus models are `claude-opus-5-6`, `claude-opus-5-5`, `claude-opus-5`, `claude-opus-4-8`, `claude-opus-4-7`, `claude-opus-4-6` and `claude-opus-4-5-20251101`.

Any of these lets the service show a summary of the reasoning and then the hint. If the developer later moves to Claude Sonnet 5.6 or Claude Opus 5.6, timing matters: those two models send the summary after the reasoning ends, so it appears following a pause, and thinking titles can show status meanwhile.